`ContentBlockUnion` is the type of each item in a response's `Content` in the Anthropic Go SDK. It is a flattened struct, so a type switch on `block.AsAny().(type)` identifies the real variant. In the `anthropic.ToolUseBlock` case, `variant.JSON.Input.Raw()` supplies the tool input as a raw JSON string for `json.Unmarshal`.

```go
for _, block := range resp.Content {
    switch variant := block.AsAny().(type) {
    case anthropic.TextBlock:
        fmt.Println(variant.Text)
    case anthropic.ToolUseBlock:
        fmt.Println(variant.JSON.Input.Raw())
    }
}
```